# Code Review: A Bedrock Launch Script Moving to Claude Code 1.0.1

A team on Bedrock upgraded from Claude Code 0.2.74 to 1.0.1 in late May 2025 and submitted its launch script for review. Angle brackets stand for the two parts of an ARN (Amazon Resource Name) on either side of a slash.

```bash
export ANTHROPIC_MODEL="<arn-start>%2F<arn-end>"
export ANTHROPIC_SMALL_FAST_MODEL="<arn-start>%2F<arn-end>"
export DEBUG=true
claude
```

**Lines 1 and 2, blocking.** The upgrade passes through version 0.2.125 (May 21, 2025), which listed a breaking change: a Bedrock ARN in either variable should no longer contain an escaped slash. Write `/` where `%2F` appears.

**Line 3, blocking.** Version 0.2.125 also removed `DEBUG=true` in favor of `ANTHROPIC_LOG=debug`, which logged all requests.

```bash
export ANTHROPIC_MODEL="<arn-start>/<arn-end>"
export ANTHROPIC_SMALL_FAST_MODEL="<arn-start>/<arn-end>"
export ANTHROPIC_LOG=debug
claude
```

**Informational: model labels.** Version 1.0.1 (May 22, 2025) started showing provider-specific model names, with Sonnet 3.7 for Bedrock and Sonnet 4 for Console. It also added `DISABLE_INTERLEAVED_THINKING` as an opt-out from interleaved thinking, which this script does not use.

**Informational: bash timeouts.** The environment variables `BASH_DEFAULT_TIMEOUT_MS` and `BASH_MAX_TIMEOUT_MS` were introduced in 0.2.108 (May 13, 2025), so they did not exist when the script was written. That release also deprecated the MCP (Model Context Protocol) wizard interface in favor of other MCP commands, and any onboarding notes that point to the wizard should be revised.

**Already present in the old version.** Version 0.2.74 (April 18, 2025) had let the Task tool perform writes and run bash commands. It had also added refreshing of dynamically generated API keys via `apiKeyHelper`, with a 5 minute TTL (time to live).